Harvest season leaves a beekeeping cooperative's developer no free weekend until next month, and the hive-log agents on Google Kubernetes Engine (GKE) still need their sandbox migration. She wants the cluster to stay put in the meantime.

Her self-hosted Claude Managed Agents sandboxes use the Agent Sandbox add-on's `v1alpha1` API, which GKE's automatic upgrades replace with `v1beta1`. A GKE maintenance exclusion holds those upgrades, and the right type depends on the version:

- **`no_minor_upgrades`:** for 1.35, or a 1.36 patch from 1.36.3-gke.1767000.
- **`no_upgrades`:** for an earlier 1.36 patch, or 1.37. GKE limits how long this one can last.

Her cluster is on 1.35, so she configures `no_minor_upgrades` and schedules the move to `v1beta1` to finish before the exclusion ends. From 1.36.3-gke.1767000 until 1.37.2-gke.1325000, waiting isn't advised even with a hold: unmoved sandboxes can break, so the move is immediate.